Getting one user profile approved for a whole application affects which tool should create an Enterprise Frontier Safeguards (EFS) workspace on Claude Platform. Approval of that kind can be requested from the Claude Console, so the workspace belongs in the Console flow and not in an Admin API call. An admin who starts with the Admin API also has to move to the Console if the response comes back with `baa_confirmation_required`.